**`thinking.type.enabled` and `budget_tokens` on Claude Opus 5.6**

`thinking: {"type": "enabled", "budget_tokens": N}` is the thinking budget form used in Messages API requests to Claude Opus 4.6, Claude Opus 4.5 and Claude Opus 4.1. Claude Opus 5.6 refuses thinking budgets. Sending this form to `claude-opus-5-6` produces a 400 error with the following message:

```text
"thinking.type.enabled" is not supported for this model. Use "thinking.type.adaptive" and "output_config.effort" to control thinking behavior.
```

The supported controls are the two that the message names: the adaptive thinking type and the effort level.